Teammates working in other languages fixed their Bedrock 400 errors by installing an older SDK, so the engineer behind a Rust telemetry annotator for weather stations goes looking for an older release too. There isn't one: the Anthropic Rust SDK has no version from before API version `2026-10-21`.

For Claude on Amazon Bedrock's `bedrock-runtime` endpoint, the Rust install is:

```bash
cargo add anthropic --features bedrock
cargo add tokio --features macros,rt-multi-thread
```

Her annotator uses Claude Opus 4.6. Claude models numbered 4.6 or lower don't support `2026-10-21` on Bedrock, and requests that send it can return a 400 error. In Rust the remedy is a header rather than a downgrade: she sets the client's `anthropic-version` header to `bedrock-2023-05-31`, which is how this SDK calls models numbered 4.6 or lower.